**Q: Does Anthropic's bio-research plugin have anything on integrating single-cell data that came from different technologies?**

Yes. The bio-research plugin, published in the GitHub repository anthropics/knowledge-work-plugins, contains a scvi-tools skill, and one of that skill's reference files is `batch_correction_sysvi.md`, found at `bio-research/skills/scvi-tools/references/batch_correction_sysvi.md`. Its title is "Advanced Batch Correction with sysVI". The file covers system-level batch correction using sysVI (System Variational Inference), a method it describes as designed for integrating data across major technological or study differences. A "system" here means something like the technology, study or lab behind a dataset, for example 10x versus Smart-seq2. The file explains when to choose sysVI over scVI, sketches the architecture, walks through a basic workflow and lists alternative approaches.